**Read-modify-write, or just send the field?**

*Q: To flip one Claude Tag setting on a Slack channel, must I fetch the whole settings object and send it all back?*

There's no need. A channel update in the Claude Tag API (beta, Claude Enterprise organizations only) takes the channel's `slch_` ID and only the settings that you want to change. Every setting that you omit keeps its value. This Python SDK call turns Claude off in one channel and leaves its instructions, model and other settings as they are:

```python
import anthropic

client = anthropic.Anthropic()

channel = client.beta.organization.claude_tag.slack_channels.update(
    "slch_011CZkZmRt4vNq8sHbYw2KdX",
    settings={"enabled": False},
)

print(channel.settings.enabled)
```

In C# and Go, the field is named `Enabled`. The request needs an Enterprise Admin API key, read here from `ANTHROPIC_API_KEY`.